**Q: Our Jest suite uses jsdom for everything because most tests touch UI components. I figured the tests that import `@anthropic-ai/sdk` could stay in that setup too. Any problem?**

There is one. The Anthropic SDK for TypeScript supports Jest 28 or greater with the `"node"` environment, and Jest's `"jsdom"` environment is not supported at this time. The environment is the setting that Jest runs your test code in, and the SDK's support covers only `"node"`.

Two things to check, then. Confirm that your Jest version is at least 28, and run the tests that use the SDK under `"node"` instead of `"jsdom"`. The restriction concerns the SDK, so it applies to the tests that load it.